Model, system prompt and tools: these three model-behavior params are all that a Claude Code report takes from the last API request after a change in release 2.1.273. Left out of the report are the request metadata and any `CLAUDE_CODE_EXTRA_BODY` fields. The change covers reports made with either of two commands, `/bug` and `/feedback`.